A two-person team building a travel-planning agent keeps users' calendar tokens in a home-made encrypted table and sends them along on every call. They want to hand that job to the platform, and they wonder whether moving from `claude-sonnet-4-6` to `claude-opus-5-6` would get them a non-beta version of the feature.

What fits is vaults in Claude Managed Agents: credentials are registered once per end user, then referenced by ID through `vault_ids` at session creation. That removes the need for their own secret store.

Switching models does not change the status. Vaults are in beta on every model, including both of those. The required beta header is:

```
managed-agents-2026-04-01
```

Beta headers give access to experimental features before they join the standard API. In the Python SDK the calls sit under `client.beta`, for example `client.beta.vaults.create(...)`.